A report built from Security posture results usually needs an "as of" time. The Compliance API supplies one, because its endpoint `GET /v1/compliance/organizations/{organization_id}/security_posture` evaluates all of the organization's controls when it is called and states that time in the response. For example, `2027-02-09T09:00:02.417305Z` means that the call and the evaluation happened then, though changes made in the few minutes before might be missing. The response field that carries this time is `evaluated_at`.